**Why is it `claude-opus-4-8` with two numbers but `claude-sonnet-5` with only one? Typo somewhere?**

Both are correct Claude API model IDs. From the Claude 4.6 generation onward, IDs carry no date and follow this pattern, where the brackets mark an optional part:

```text
claude-{name}-{major}[-{minor}]
```

A release with a minor version includes both numbers: `claude-sonnet-4-6`, `claude-opus-4-6`, `claude-opus-4-7` and `claude-opus-4-8`. A major-version release leaves the minor segment out entirely, which is why Claude Sonnet 5 is `claude-sonnet-5` and Claude Opus 5 is `claude-opus-5`. The pattern doesn't describe models from before the 4.6 generation, whose Claude API IDs end in a snapshot date.